Adding columns to a BigQuery table that already exists can be done through the REST API by sending a schema that is a superset of the current one, so the existing fields appear together with the additions. That schema goes in a partial update, which for tables is `PATCH /projects/{p}/datasets/{d}/tables/{t}` (project `{p}`, dataset `{d}`, table `{t}`). The bigquery plugin's bigquery-api skill in anthropics/claude-tag-plugins notes this technique, and it lists `PUT` on that path separately as a full replace.